Details of an automatic raise show up in the Anthropic Terraform provider's spend-limit report only when a row's `source` is the member's own per-user limit, of type `user`, and that limit carries such a raise. In every other case the value is `null`. The details belong to whichever limit `spend_limit_id` points to. They are exposed as `auto_raise` within `items` of the `anthropic_beta_effective_spend_limits` data source, in a provider that is in public beta.

```hcl
data "anthropic_beta_effective_spend_limits" "report" {}

output "raised_limit_ids" {
  value = [for row in data.anthropic_beta_effective_spend_limits.report.items : row.spend_limit_id if row.auto_raise != null]
}
```